**Where the three agent files sit**

Three agent files, `renewal-watcher.md`, `deal-debrief.md` and `playbook-monitor.md`, share a folder named `agents/`. Next to that folder are a `skills/` folder, `hooks/hooks.json`, `.claude-plugin/plugin.json`, `.mcp.json`, `README.md` and `CLAUDE.md`. That last file is the team practice profile: the cold-start interview writes it and the user edits it. Together these items make up `commercial-legal/`, the Commercial Counsel plugin's directory in Anthropic's claude-for-legal GitHub repository.